A basic prototype typically took months to put together until very recently, according to Anthropic. With AI largely removing that hurdle, many first-time founders, and even experienced ones, go from idea directly to prototype and take the fact that it exists as proof their hypothesis was right, though the hypothesis was never tested. Anthropic's Founder's Playbook for AI-native startups calls this Idea stage error "mistaking building for validating."